On the runbook for a brewery's batch-tracking assistant, the final line just says "clean up." The assistant runs in Claude Enterprise and reaches fermentation records over an MCP tunnel deployed with Helm. The engineer rewriting the runbook wants to know what that line should list after a credential swap.

The swapped credential is the connect token, which the tunnel client reads when it starts. Cleanup begins only when no install uses the old token, because revocation disconnects any install still relying on it. Two steps follow, in this order:

1. The Owner (Owner or Primary Owner) revokes the old token.
2. In each cluster that received a new Secret for the new token, the engineer deletes the old Secret, whose name was recorded during the switch.

The runbook also needs a warning: after revocation, don't roll back to a revision that names an old Secret.